# Worked example: an App Store subscriber whose Claude account is claimed

Priya has two personal Claude accounts: a Max plan under priya@yourcompany.com, bought through the Apple App Store, and a Free account under her Gmail address. Her company adopts Claude Enterprise, and its admin initiates a domain claim, the process that closes personal Free, Pro, Max, and Ultra accounts on the company's email domain.

**Scope.** Only the Max account is involved, because it sits on the organization's verified domain. The Gmail account is untouched.

**Timing.** An email and an in-product notification give Priya a deadline for choosing what happens to her data. It's at least 30 days from the day the admin started the claim.

**Choice.** She wants her existing conversations at work, so she gets a seat from her admin and selects "Bring what you can." She accepts that the organization will be able to reach what moves just as it reaches its other data: its Primary Owner can export those conversations, and its retention policies will cover them.

**After the move.** The moved data remains in the Enterprise workspace. Since she subscribed through the App Store, her personal account closes a few weeks after the move. It's then deleted per Anthropic's data retention practices, along with anything that didn't move, and that can't be undone.

**Billing.** Anthropic can neither cancel nor refund an App Store subscription, and Apple would keep charging her even with the account closed. She cancels it herself:

1. Open the Settings app on the iPhone or iPad.
2. Tap her name at the top, then "Subscriptions."
3. Find the Claude subscription and tap "Cancel Subscription."